Proxying a WebSocket connection through nginx for a Zoom Realtime Media Streams (RTMS) app involves HTTP/1.1 and a pair of upgrade headers sent on to the backend. The `Upgrade` header is filled from the `$http_upgrade` variable, while the `Connection` header carries the literal `"upgrade"`:

```nginx
proxy_http_version 1.1;
proxy_set_header Upgrade $http_upgrade;
proxy_set_header Connection "upgrade";
```

These three lines sit alongside `proxy_pass` in the example `location /my-app/rtms-socket` block of the RTMS quickstart, a reference file of the Zoom plugin in Anthropic's knowledge-work-plugins repository.